**Claude quoted a channel, then said it couldn't access it**

Sofia, a product manager, asked Claude in Slack what customers were saying about a release, and the reply included findings from the public #customer-feedback channel. When she followed up by asking it to read that channel, Claude answered "I can't access that channel." She suspected someone had revoked a permission.

Usually access hasn't changed. Claude Tag (Claude in Slack) can search a public channel without being a member, but it can't read the channel directly without being invited. Search results and direct reads therefore come and go differently.

To allow direct reads, Sofia types this in #customer-feedback itself, in the channel's message box, because Slack rejects it inside threads:

```
/invite @Claude
```

Then she asks again in a new thread. This applies to public channels; a private channel is readable only from inside it.